An associate reviewing a draft demand letter notices bracketed markers wherever legal authority belongs, along with small tags noting where material came from. He is tempted to clean them out and treat the references as good.

The draft came from the cease-desist skill in the ip-legal plugin of Anthropic's anthropics/claude-for-legal repository, and the skill is explicit on both points. Every `[CITE:___]` placeholder is unverified until a citator run, so he should not rely on any of them before that check. Source attribution tags stay on the draft. The plugin's README explains their purpose: citations are tagged by source so the reviewer knows which ones came from a research tool and which ones need checking. It also says that every output is a draft for attorney review, and a lawyer reviews, verifies and decides.